When a drone finishes surveying a vineyard, a shell hook should put Claude to work on the flight logs. The agent (`agent_abc123`) and its cloud environment (`env_abc123`) exist already, and only the call that begins the work is missing.

That call creates a session in Claude Managed Agents (beta `managed-agents-2026-04-01`). A minimal cURL request sends three fields: `agent`, `environment_id` and `async_tools`.

```bash
HEADERS=(
  -H "Content-Type: application/json"
  -H "x-api-key: $ANTHROPIC_API_KEY"
  -H "anthropic-version: 2026-10-21"
  -H "anthropic-beta: managed-agents-2026-04-01"
)

curl -X POST https://api.anthropic.com/v1/sessions \
  "${HEADERS[@]}" \
  -d '{
    "agent": { "type": "agent", "id": "agent_abc123", "version": 1 },
    "environment_id": "env_abc123",
    "async_tools": { "type": "enabled" }
  }'
# -> { "id": "sesn_abc123", ... }
```

`agent` names the existing agent, `environment_id` names the environment, and `async_tools` is set to `{"type": "enabled"}`. The hook reads `id` from the response, which is a session ID such as `sesn_abc123`.